An experiment that switches a Claude conversation's top-level effort partway through, then totals the cost, may be measuring lost cache as well as effort. The Messages API can invalidate some or all of the prompt cache on such a switch, and the resulting noise gets charged to the effort level under test. To compare medium with low cleanly, give each its own sessions. The rule is to keep effort fixed within any session measured for cost.